# Self-check quiz on Linked billing, with answers

Linked billing is a beta feature of Claude Platform OAuth on the Claude API. It lets a product's customers pay for the product's Claude usage through their own Claude organization.

**1. Two startups consider the feature. One sells a consumer journaling app, and the other sells tooling to companies that already build on Claude Platform. Which is the better match?**
The second. The feature fits a product whose users are mostly Claude Platform customers with a Claude organization of their own.

**2. What must be true of the developer's own billing arrangement?**
The developer's organization has to pay Anthropic directly. Prepaid credits and invoiced billing both satisfy this.

**3. An engineer at a customer clicks "Link your Claude organization" but holds neither the Admin nor the Billing role there. Can they approve the app?**
No. Approval on Claude's approval page takes one of those two roles in the customer's Claude organization.

**4. The Admin who approved the app resigns. Must a colleague link again?**
No. The connection that linking creates is owned by the organization, so it outlasts the approver's departure.

**5. A developer plans to wait for a message from Anthropic whenever a customer unlinks. What is wrong with the plan?**
No such message comes. The developer has to check whether customers are still linked.

**6. How can a customer bound what one app costs them?**
They can set a monthly spend cap for that app. Once it is reached, the Claude API refuses requests billed to them.